**Q: This one has me stumped. I'm installing tau2-bench on my work laptop and get `Because there are no versions of <package>`, yet I can see the package on public PyPI. What's going on?**

Your environment probably proxies PyPI through a private mirror, which is common in corporate setups, and the mirror is blocking that package. That is how the τ-bench setup guide in Anthropic's "Picking the Right Model" workshop reads the error.

If the package belongs to an extra you don't use, the guide's fastest path is to remove the extra. `voice` is the usual culprit, with packages such as `aws-sdk-bedrock-runtime` and `livekit-agents`. Delete that whole extra block from tau2-bench's `pyproject.toml` and take it out of the `all = [...]` meta-extra. Delete `uv.lock` before re-running `uv sync`, and don't commit the edits.